# Worked example: starting a second change while a watch runs

Priya has run `/ship` in Claude Code on her branch `fix-pagination`. The review is over, and Claude is now in a watch, which means it keeps working on the pull request's checks, comments, and conflicts from her session.

She wants to begin an unrelated feature. Claude edits files in the checkout that she uses, and the watch needs the session open, the computer awake, and `fix-pagination` checked out. So she leaves that folder as it is, makes a second clone of the repository in another folder, and opens a new Claude Code session there for the feature.

Later she notices a typo in the first pull request and returns to the first clone. She fixes the file and commits it promptly, because Claude can edit a file that she is working on and can commit it. Claude Code does set limits: when Claude acts without a message from her, it refuses `git stash`, `git reset`, `git checkout`, `git add -A`, and `git commit -a` from Claude.

She pushes by naming the remote and the branch:

```bash
git push origin fix-pagination
```

She leaves out `-u` on purpose. Running `git push -u` or `git branch -u` changes git's settings, which ends the watch. Had she not pushed at all, her commit could have gone up the next time Claude pushed.

When she returns to the first session, Claude has written that the checks pass and the comments are answered. Priya merges the pull request on her code host herself. Whether the merge is allowed depends on her permissions and on the branch rules of the repository.